**Q: We're porting a Claude Opus 5.6 extraction job to Amazon Bedrock. Our rule is that any 400 means a bad request and gets fixed in code. Does that hold for structured outputs?**

Not for every 400. When Claude Opus 5.6 or Claude Sonnet 5.6 never produces output matching your JSON schema, Amazon Bedrock reports it as a 400, or as an `error` event if you are streaming. It does not send the 200 with `stop_reason: "schema_enforcement_failed"` that signals this failure otherwise.

In that case the request itself is valid. Discard the output, run none of its tool calls, and route it through the same handling as the stop reason. A resend can succeed, although server tools can then run again.